**Which field in the settings file holds my AWS access key when self-hosted Claude Managed Agents uses Amazon Bedrock?**

The Bedrock settings below contain no key field. Under `inference:`, you name the provider and a region:

```yaml
inference:
  provider: bedrock
  region: us-east-1
```

A self-hosted Claude Managed Agents server configured this way signs its Amazon Bedrock calls with whichever credential the AWS SDK's default credential chain locates on the host. That may be a task role or a pod identity. If you are running the server on a workstation, it may be `AWS_PROFILE` or `AWS_ACCESS_KEY_ID`. So the job is to make an AWS credential discoverable on the host, and `us-east-1` is just an example region.